An admin who opens every host to Claude Tag may wonder whether a connector's credential, such as a Datadog API key, could be sent to those hosts. It isn't: the credential travels only to that connector's allowed websites. Allowed requests to hosts outside every connector's coverage pass with no credential, and requests to the hosts of a federated connection can pass uncredentialed too. These rules hold under the `*` domain entry, the allow-all entry for Agent Proxy requests, which never has a credential of its own.